A construction software vendor generates site reports as Word documents. One customer group is served through Claude Platform on AWS, another through Claude Models on Google Cloud (Anthropic managed), and internal tools use the Claude API. The lead developer fears having to build a separate document generator for each.

Agent Skills, packages of instructions and optional scripts that Claude uses when relevant, cover all three. On the Claude API, Claude Platform on AWS and Claude Models on Google Cloud (Anthropic managed), Skills are available through both the Messages API and Managed Agents, for all models. With the Messages API, the vendor lists each Skill's `type` and `skill_id` in `container.skills` and includes the code execution tool. With Managed Agents, it uses the agent's `skills` array or a GitHub repository mounted on the session.